`system_rerendered`, along with `tool_set_changed`, `tool_schema_changed` and `predecessor_missing`, can be triggered by code that runs at a model switch. A switch alone never fails the prefix check of preserved thinking, which tests whether the conversation before a `thinking` block is unchanged. The break comes from a re-rendered prompt or tool list that persists past the switch, such as a fallback banner or a prompt keyed to the last responding model, or from stripped thinking. After a downgrade, the edit is reported only on the next Claude Fable 5.1 turn.